A colleague hands over a shared folder of Terraform code that defines a homework-help agent for a tutoring marketplace. The root configuration names the right publisher, yet initialization fails as soon as the folder is included, with Terraform looking for the plugin under `hashicorp/anthropic`.

The shared folder is a module, and it lacks its own provider declaration. Every module that uses the Anthropic Terraform provider (in beta) has to repeat the `required_providers` entry. Without it, `terraform init` tries `hashicorp/anthropic` in place of `anthropics/anthropic` and stops. The fix goes inside the module:

```hcl
terraform {
  required_providers {
    anthropic = {
      source = "anthropics/anthropic"
    }
  }
}
```

This copy has no `version` line. The constraint, such as `version = "~> 0.3.0"` updated to the newest minor version on the Terraform Registry, belongs in the root module alone.